# Review notes on a draft Claude Design launch plan

The draft under review, for an organization on the Enterprise plan, reads: "Give all staff Claude Design on Monday, send one email, and build the design system later."

**On opening to everyone at once.** Claude Design sets no strict limit on how many users an organization can onboard at a time, so the plan isn't blocked by a cap. A phased rollout is still the recommended route, because it protects quality and supports adoption. On Enterprise, custom roles make phasing possible: the Design capability, found under Artifacts, determines which roles have access.

**On building the design system later.** The order should be reversed. The design system holds the organization's brand, typography, color palette, and component patterns, and without it staff will get functional but generic output. An experienced designer should set it up before access broadens.

**Suggested replacement sequence.**

1. A group of 2–4 trusted designers and design leads creates and validates the design system and product templates, then reviews output for brand consistency before the next phase begins.
2. The full design team joins and stress-tests the system across real projects.
3. Product managers, UX researchers, and adjacent functions are onboarded.
4. Access extends to the entire organization or to specific departments.

**On the single email.** One message won't cover four phases. Announce each phase clearly so that people know when they are next. Consider a short training session or office hours for the early phases. The plan should also name a feedback channel for design system improvements and a way to circulate examples of creative uses inside the company.